Container hardening belongs to the operator when a Claude Managed Agents environment uses `config.type: "self_hosted"`, the mode where bash, file operations and code run in your own container. Anthropic cannot sandbox tool execution inside that container, and it cannot verify the image or the supply chain behind it. Hardening steps include running as non-root, using a read-only root filesystem and dropping capabilities. The process that executes tools should also get the least privilege it can work with. In a `cloud` environment, by contrast, Anthropic handles container lifecycle and hardening.